Tasks in third-party (3P) deployments of Claude Desktop changed in v19.56994.1 (2026-12-22) so that Claude Code can start while a person types, as it does in the Code tab. Because of the earlier start, three things can run even if nothing is sent: plugin hooks, an AWS profile's `credential_process`, and the `otlpHeadersHelper` script.